A freelance brand designer settled a billing dispute once by pointing to a client's note approving a logo color, so she wants to keep every such note. She has saved a .zip of each project and assumes the feedback is inside. It isn't. When work moves from standalone Claude Design (claude.ai/design) to Claude, two things stay behind: her chats with Claude and the comments on her projects and design systems. Project downloads leave out chats and comments too.

Both remain in the standalone version and are deleted some time after it closes on December 14, 2026. After a move, she can still read them in the project's read-only standalone copy until the close. Before that date, she needs to open each project there and save whatever approvals, decisions, or instructions she wants from the chats and comments.